**Nudging an executor that consults the advisor too rarely**

The advisor tool, a beta feature of the Claude Messages API enabled with the `advisor-tool-2026-03-01` header, pairs two models. A faster, cheaper executor model does the task, and it can call a more capable advisor model partway through for strategic guidance. An executor that seldom makes that call gets little from the pairing.

The mid-conversation nudge addresses this. When a Haiku executor finishes its first assistant turn without calling the advisor, the application adds a brief reminder as an extra user message, placed ahead of the second assistant turn. Anthropic's example wording reads:

> You have not consulted the advisor yet. If the task has a non-obvious design decision or a failure mode you haven't ruled out, call advisor now before committing to an approach.

Anthropic's example agent loop controls placement with a constant named `NUDGE_TURN`, the number of the assistant turn that the reminder precedes when no advisor call has occurred yet. Its default is 2. That position usually falls in a useful window: the executor has had a turn to orient itself on the task, yet it has not settled on an approach, so advice can still shape the work.

How much the reminder helps depends on the executor. Anthropic measured task pass rates with the nudge and found three outcomes. Claude Haiku 4.5 executors gained roughly 7 percentage points. Sonnet executors showed no measurable change. Opus executors did slightly worse, and for that reason an Opus executor should not receive the nudge.